So that agents and humans on the same team can collaborate and learn from one another, Meko lets two kinds of stored material pass between them: agent memory and the documents in its knowledge base. The sharing is selective. Meko, which is offered as a plugin in the Claude marketplace, counts both agents and humans as teammates for this purpose.